**The `/mobile` command in Claude Code**

The `/mobile` command, run inside Claude Code, shows a QR code for claude.ai/mobile.

```text
/mobile
```

Scanning the code opens the app store that matches your phone, so you can install the Claude app. The command is useful when you don't have the app yet and want to use Remote Control, the Claude Code feature that lets the Claude app for iOS or Android continue a session running on your machine.